A home-renovation planner chats with customers across weeks of decisions, and its developer had told the Python client to condense long histories. Elsewhere, a small utility in the same codebase sends pre-encoded bytes through the client. Upgrading to the `anthropic` Python SDK 1.x breaks both spots.

The history setting was `compaction_control`. It breaks on 1.x, and server-side compaction replaces it, so the argument comes out of the code and the planner adopts compaction on the server side. The bytes were passed with `body=`, and on 1.x they go through `content=`:

```python
# 0.x
body=payload_bytes

# 1.x
content=payload_bytes
```

Both are required edits in a 0.x to 1.x upgrade. A final search for `compaction_control` and for `body=` arguments holding bytes shows whether any call site was missed.